The build server for a fitness-coaching app exports `ANTHROPIC_API_KEY` for its test suite. A developer adds a job on the same machine that reads spending with an access token, sets the token variable, and finds that the token isn't the credential in use.

The cause is precedence. When both variables are set, the SDK and the `ant` CLI use the key. To call the Usage and Cost Analytics API (beta) with an access token, the job must set `ANTHROPIC_AUTH_TOKEN` and unset `ANTHROPIC_API_KEY`:

```bash
unset ANTHROPIC_API_KEY
export ANTHROPIC_AUTH_TOKEN="<access token>"
```

If the job makes direct HTTP requests instead, the token travels in an `authorization: Bearer` header, in place of the `x-api-key` header:

```text
authorization: Bearer <access token>
```

For a Claude Console organization, an access token with the `org:admin` scope is an accepted credential for this API.